`BetaManagedAgentsAWSRoleExecutionIdentity` is the object that API responses use to show the execution identity of a session in the beta Claude Managed Agents API for Amazon Bedrock. The execution identity is the AWS IAM role that the session runs as. The object has two fields: `type`, which is `"aws_role"`, and `role_arn`, a string holding the IAM role's ARN.

```
BetaManagedAgentsAWSRoleExecutionIdentity object
  type: "aws_role"
  role_arn: string
```